# How single sign-on connects Claude Desktop to an LLM gateway

An organization that routes Claude Desktop through an LLM gateway can let people authenticate as themselves. With single sign-on, every user signs in with their own work account at an identity provider: Microsoft Entra ID, Okta, or another OpenID Connect (OIDC) provider. The administrator has no shared API key to hand out. Once the user has signed in through the browser, Claude Desktop attaches a per-user token to every request it sends to the gateway, and the gateway checks that token to establish who is calling.

Three things have to be in place first. The gateway must be able to validate JSON Web Tokens (JWTs), which LiteLLM, Kong, Envoy, and Azure API Management all can, and it must meet Claude Desktop's gateway requirements. The administrator needs admin access to the identity provider in order to register a new application. Finally, there has to be a way to push managed configuration to user devices, which is the organization's existing MDM (mobile device management) system.

The identity provider must work without a client secret, and this rules out Google Workspace. Google's token endpoint demands a client secret even from a client of the **Desktop app** type, and Claude Desktop sends none in this sign-in. An organization that wants Google sign-in should use a gateway that runs its own sign-in, such as a Claude apps gateway.

After deployment, a user who opens Claude Desktop sees a **Sign in with your organization** button, which opens the organization's sign-in page in the browser. The app then keeps the user signed in and refreshes the token in the background. When the session is revoked or expires under the tenant's policy, a **Sign in again** prompt appears and reopens the sign-in page in the browser.